`external_user_details`, as returned by the Claude API's beta Create User Profile endpoint, always lists all of its fields, including the ones that the request omitted. A field stays `null` until the platform supplies a value. The object is absent under the legacy `user-profiles-2026-03-24` and `user-profiles-2026-08-18` beta headers. This response came from a request that sent neither hash:

```json
"external_user_details": {
  "account_status": "active",
  "country": "US",
  "email_hash": null,
  "entity_type": "business",
  "name_hash": null,
  "onboarded_at": "2024-11-02T08:15:00Z",
  "reference_id": "user_12345"
}
```